**Claude Code hooks: reference notes**

*Definition.* Hooks are user-defined commands, HTTP endpoints or LLM prompts that give more deterministic control over Claude's behavior in Claude Code. Each fires on a specific event in Claude's lifecycle, such as a file edit, a tool call or session start.

*Registration.* A hook can be registered in `settings.json`, in managed policy settings, or in the frontmatter of a skill or an agent.

*Types.* The types include command, HTTP, mcp_tool, prompt and agent. Triggering is deterministic for all of them, but execution differs.

| Type | Execution | What the harness does |
|---|---|---|
| command | Deterministic | Runs the handler |
| HTTP | Deterministic | Runs the handler |
| mcp_tool | Deterministic | Runs the handler |
| prompt | Claude's judgment determines the output | Makes model calls in a separate window |
| agent | Claude's judgment determines the output | Makes model calls in a separate window |

*Context cost.* The cost is low, because a hook's configuration or instruction lives outside the main context window.

*Output.* Most hook output is not saved to the main context window unless the configuration explicitly returns it. Take a hook on the `PreCompact` event that backs up the chat history to another file before compaction. The backup is made, but Claude does not know which file holds it. Some output does reach the main window: the standard error of a blocking hook is saved in context, so that Claude knows why the call was denied.